To switch off one desktop tool, such as `zoom`, in the Anthropic Python SDK's computer toolset (`computer_toolset_20260801`), you set that tool's `enabled` value to `False` when you construct the driver. A driver is your subclass of the beta class `BetaAbstractComputerToolset20260801`, called `MyDesktop` below, which forwards its keyword options to `super().__init__`. The option that carries these per-tool switches is `configs`, a dictionary keyed by tool name.

```py
with MyDesktop(backend, confirm=confirm, configs={"zoom": {"enabled": False}}) as desktop:
    ...
```

Here `backend` is whatever reaches your desktop, and `confirm` is your approval callback.